With the beta MCP connector, attaching a Model Context Protocol (MCP) server to a Messages API request does not mean every related question becomes a tool call. Supported models such as `claude-opus-5-6` answer general knowledge questions about the connected service directly. Given a Notion server, "how do Notion databases work?" gets a direct answer, whereas "what's in my Projects database?" triggers the tool.